**Claude Code keeps asking before it deletes things on my USB stick. How do I switch that off?**

If the reason on screen reads `Dangerous rm operation on mounted drive path`, you are seeing Claude Code's mounted drive prompt, which appears on macOS, Linux, and WSL when a recursive `rm` targets a listed drive path such as `/Volumes/USB/build`. Disable it with an environment variable, set in your shell before you launch Claude Code from that same shell:

```bash
export CLAUDE_CODE_DISABLE_MOUNTED_DRIVE_RM_PROMPT=1
claude
```

Only that one check goes away. An `rm` on a mounted drive can still prompt for other reasons, for instance when the target lies outside your working directories, contains a `*`, or is itself a critical path.